**Taking a domain off a Claude organization's allowed list**

When a company stops using one of its email domains, an Owner can remove it from the allowed email domains of the Claude Team or Enterprise organization. Removal happens in the same place as adding: the Owner opens the modal named "Update organization email domains," finds the domain in question and clicks the trash can icon on its right.